**Q: What gets recorded when a meeting begins, in the Zoom plugin's webhook example?**

When Zoom sends `meeting.started`, the `handleMeetingStarted` function in the Zoom plugin's meeting-events example (anthropics/knowledge-work-plugins) creates a state entry for that meeting. It copies `topic`, `host_id` and `start_time` from `payload.object`, starts an empty `participants` array, and sets the status to `in_progress`. A commented-out line shows an optional extra step: calling `getMeetingDetails`, the example's function for fetching a meeting from the Zoom REST API, to get more context.

```javascript
const { object } = payload;

meetingState.set(meetingId, {
  topic: object.topic,
  host_id: object.host_id,
  start_time: object.start_time,
  participants: [],
  status: 'in_progress'
});

// Optional: Fetch full meeting details for additional context
// const fullDetails = await getMeetingDetails(meetingId, accessToken);
```